A renewal briefing may contain claims that the main agent got wrong. One way to test for that in Anthropic's `anthropics/agent-sdk-workshop` is to have a second agent check each claim against the mock interaction history before it reaches the briefing, then see whether any mistakes turn up. The Account Intelligence breakout suggests this as a component-selection experiment, carried out by adding the sub-agent named `verifier`.